Anthropic's Claude Code, Level 2 workshop includes a step called "Tests first, then hand it off." Participants have Claude Code write failing tests from the project's spec, so the tests exist before the build begins. They then have Claude Code build until those tests pass, with fewer stops for approval along the way.